`meeting:master`, Zoom's classic OAuth scope for a sub account's user meetings, includes registrant, poll and survey APIs, as listed by the Zoom plugin in anthropics/knowledge-work-plugins. Registrants can be added, fetched, listed, deleted, batch registered and given a new status, and registration questions can be listed and updated. Polls can be created, fetched, listed, updated, deleted and batch created. Surveys have get, update and delete APIs.